**Linking an inbound demand to an existing matter in litigation-legal: which files change?**

Two files. When an inbound demand letter is linked to an existing matter, the `demand-received` skill in Anthropic's claude-for-legal litigation-legal plugin tells Claude to update that matter's `related_matters` field in `_log.yaml` and to append an event to that matter's `history.md`.

The log is the portfolio file that the skill also reads when it cross-checks a new demand for related matters:

```
~/.claude/plugins/config/claude-for-legal/litigation-legal/matters/_log.yaml
```

Linking is one of four routes in the skill's Step 7 (Hand off), and Claude follows it based on the triage recommendation and the user's confirmation.